Hassan followed the Claude Cookbook tutorial "Building a session browser" (published March 30, 2026) and now wants to turn his notebook into a real data analysis assistant. One line near the top makes him hesitate, because he cannot tell whether the history features depend on it:

```python
MODEL = "claude-haiku-5-5"
```

The tutorial, written for the Python Claude Agent SDK, uses `claude-haiku-5-5` because its demo sessions are short and meant to be cheap and fast. They are single-turn prompts such as a haiku about merge conflicts, created only so that there are stored conversations to browse. A real product should pick whatever model fits its agent.

Hassan therefore chooses a model according to the analysis work his assistant performs, assigns it to `MODEL`, and passes it as `ClaudeAgentOptions(model=MODEL)` when he calls `query()`.